**Keeping debt balances from going negative**

No debt balance in a leveraged buyout model may fall below zero, and Excel's `MAX` or `MIN` functions, used appropriately, enforce that limit. Order matters as well. Where several tranches of debt exist they usually rank by priority, so cash swept toward repayment should follow that ranking, known as the priority waterfall. Both rules are given to Claude by lbo-model, a skill within the model-builder agent plugin of Anthropic's financial-services repository on GitHub.